An aquarium's tank-chemistry assistant is about to go live, and the developer wants to explain to a teammate, hop by hop, how a question from Claude reaches the private MCP (Model Context Protocol) server and comes back.

In MCP tunnels on Claude Platform, a research preview available by request, the sequence has three steps:

1. cloudflared, the connector inside the aquarium's network, opens an outbound connection on port 7844 to the tunnel edge on Cloudflare's network. That connection stays open.
2. The Anthropic back end sends the MCP request to the edge over outer mTLS. The edge carries it over the open connection to cloudflared, which passes it to the proxy, Anthropic's routing component, at `localhost:8080`.
3. The proxy routes by hostname to the upstream MCP server, the tank-chemistry server.

The response travels the same hops in reverse order.